Plugin adoption and artifact creation became trackable through new endpoints that Anthropic announced on July 2, 2026. An organization that wants to know how much its skills are used and what they cost can get that too, since each skill reports those figures itself. This reporting belongs to the Claude Enterprise Analytics API, the programmatic route to usage and cost data.